**`group_by[]` in the gateway cost report**

The `group_by[]` query parameter splits the Claude apps gateway's cost report, `GET /v1/organizations/analytics/cost` (gateway v2.1.317 or later), into rows. The value `actor` gives a row per developer, and `rbac_group_id` gives a row per identity provider group. A developer who belongs to several groups counts in each group's row. With `$STARTING_AT` holding the required start timestamp:

```bash
curl -sS -G https://claude-gateway.internal.example.com/v1/organizations/analytics/cost \
  -H "x-api-key: $GATEWAY_ADMIN_WRITE_KEY" \
  --data-urlencode "starting_at=$STARTING_AT" \
  --data-urlencode "group_by[]=actor"
```